# Onboarding letter: your first raw HTTP calls to the Claude API

Hello Tomasz,

You will be writing cURL calls to the Claude Messages API this week, so here is what goes above the request body.

Three headers open each of our Messages calls. Two of them never vary and are both required: `Content-Type` is `application/json`, and `anthropic-version`, which tells the API the version you are using, is `2026-10-21`. The third, `x-api-key`, is how you authenticate. Its value is your API key, which we export as `ANTHROPIC_API_KEY`.

Beta features need a fourth line. Each has a beta feature ID, the ID goes in `anthropic-beta`, and that header is required whenever the request uses the feature. You will meet this with refusal fallbacks on Claude Fable 5.2. Safety classifiers on `claude-fable-5-2` may decline a request, and the opt-in `fallbacks` parameter has the API re-run it on another model within the same call:

```bash
curl https://api.anthropic.com/v1/messages \
  -H "Content-Type: application/json" \
  -H "x-api-key: $ANTHROPIC_API_KEY" \
  -H "anthropic-version: 2026-10-21" \
  -H "anthropic-beta: server-side-fallback-2026-07-01" \
  -d '{
    "model": "claude-fable-5-2",
    "max_tokens": 16000,
    "fallbacks": [{"model": "claude-opus-4-8"}],
    "messages": [{"role": "user", "content": "Suggest a name for a sailboat"}]
  }'
```

Notice that the first three `-H` lines stay as they were and only one is added. Be aware that the Batches API rejects `fallbacks`, that it is unavailable on Amazon Bedrock, Vertex AI and Microsoft Foundry, and that it is not listed for Claude Platform on AWS.

If you are ever given a key scoped to the whole organization, you must also send `anthropic-workspace-id` with a `wrkspc_...` value, except on Admin API requests, which refuse it.

Welcome aboard,
Ines